**Fine product detail and QuickDesign's resolution choice**

Engraving, label text and stitching are the kinds of fine product detail that justify a higher resolution in the QuickDesign skill (anthropics/claude-plugins-community). When a video integrates a product with such detail, and pixel fidelity matters once Seedance renders the video downstream, the skill allows `4K`; it says to use that setting only then. Talking-head shots, selfies and lifestyle edits stay at the `2K` default. The rule is written for the skill's image-edit model, Nano Banana 2 (Gemini 2.5 Flash Image).